The container used by the Claude API's code execution tool ships with Python already installed. Claude works with it in two steps: the file operations sub-tool, which creates and edits files, writes the Python code, and a Bash command then runs it. Because the container has no internet access, Claude can't download packages at runtime. The code is limited to the libraries that come pre-installed.